**Estimating the cost of a run that mixes models**

To forecast the token cost of a large multi-agent job in Claude Managed Agents (beta), take the tokens expected on each model and apply that model's rates, as for any other tokens in the session. No line needs adding for the execution itself, which carries no separate charge. Check the estimate against the session's budget too, because every model request from the workflow run counts toward it.